# No-extra-cost changes in Claude API latency work: verifying them and crediting them

Changes that shorten the wait on a Claude API workload fall into two groups by price: those that keep spending at or below today's level, and paid levers, which buy speed with more money. The first group tends to be mishandled in two ways.

## Trusted without evidence

Caching, streaming and limits receive no exemption from checking. Workloads differ, so describing any of these changes as "free" or "safe" is an error until the project's eval (its test of answer quality) shows that quality held on the workload in question. A win needs two pieces of evidence: that eval result, and a measurement showing that the wait fell. Where a project has no eval, changes remain proposals, and their timings are labeled "quality not checked".

## Hidden behind the paid result

Consider a team that keeps a caching change at no added cost and also measures a paid lever. If its report opens with the faster, dearer configuration and leaves out the no-extra-cost result, readers cannot see what caching contributed. That contribution appears only when both results stand side by side:

| Result | What it tells the reader |
|---|---|
| Best at no more than today's cost | What the changes give with no money added |
| Best within the user's cost limit | Compared with the first row, what the extra dollars buy |

Each result shows seconds, quality, cost per task and the number of runs behind it. When a single configuration is best on both counts, the report says so.

## Further reading

"Latency optimization on the Claude API" is the published cookbook on this subject, available at https://platform.claude.com/cookbook/latency-optimization-latency-optimization.